Success alone does not prove that the retry of a refused Claude request got its discount. Some retries are served at the normal price when their credit token fails, so an application that watches only for failed calls would miss the extra cost. The cause can be found by logging `usage.fallback_credit.status.reason` from the response. Retries that behave this way are called best-effort retries, part of the fallback credit beta on Claude Platform (header `fallback-credit-2026-07-01`).